Hearing which text a deletion shortcut removed became possible for screen-reader users of Claude Code on July 22, 2026. In version 2.1.218, pressing `Ctrl+W`, `Ctrl+U`, `Ctrl+K`, `Option+Delete` or `Cmd+Backspace` to delete a word or line produced an announcement of the deleted text. These announcements applied when Claude Code ran in `--ax-screen-reader` mode.